**Short sessions and a summary nobody needs**

Dev maintains an invoice-checking agent on the Claude API. A run takes a handful of turns and ends far below the context limit. He copied a configuration from a long-running research agent, and it includes automatic summarizing of earlier conversation.

That summarizing is compaction, which distills the context window into a summary so that a long conversation can continue. When sessions stay well under the context window, skip it. Compaction is lossy: specific details get summarized away. An agent that doesn't need the headroom would be paying fidelity for nothing, and for Dev that could mean an exact invoice amount.

He can leave compaction out of this agent's configuration. Before adding any context-management primitive, whether compaction, tool-result clearing or the memory tool, the question to ask is which specific problem in the workload it solves.